Kenji's team knows Next.js and PostgreSQL well, and he wants to find out whether an app planned with those tools will deploy through an existing automated pipeline without changes. For the archived AWS re:Invent 2025 repository anthropics/riv2025-long-horizon-coding-agent-demo, the answer is in `BUILD_PLAN_TEMPLATE.md`. The CI/CD pipeline natively supports a specific stack: a React + Vite frontend with build output in `dist/`, an AWS Lambda + API Gateway backend, DynamoDB for persistence, and CDK for infrastructure.

Kenji's preferred tools fall outside that list. The template does allow a different stack, and names Next.js, PostgreSQL and ECS as examples, but it says the plan should then note which workflows or IAM policies would need adjustment. His `BUILD_PLAN.md` would therefore state his stack in the overview and list those needed changes beside it.